Priya maintains an internal coding assistant, and each time it needs something from GitHub, her own backend receives the request, calls GitHub and passes the answer back. She wants that relay gone. In Claude Managed Agents, an MCP toolset fits: it points the agent at an external server that implements the Model Context Protocol, and Anthropic proxies the calls with no round-trip through her application. Two declarations are needed in the Python SDK: `mcp_servers` lists the server, and `tools` enables its tools.

```python
from anthropic import Anthropic

client = Anthropic()
agent = client.beta.agents.create(
    name="repo-helper",
    model="claude-sonnet-5-5",
    system="You navigate GitHub repositories on behalf of the logged-in user.",
    mcp_servers=[
        {
            "type": "url",
            "name": "github",
            "url": "https://api.githubcopilot.com/mcp/",
        }
    ],
    tools=[
        {
            "type": "mcp_toolset",
            "mcp_server_name": "github",
            "default_config": {
                "enabled": True,
                "permission_policy": {"type": "always_allow"},
            },
        }
    ],
)
```

The `mcp_server_name` value matches the server's `name`, here `"github"`. A service reachable only inside Priya's own network calls for a custom tool instead.